Interleaved thinking, or reasoning between tool calls, is offered on Amazon Bedrock (bedrock-runtime) through the Messages API. The available models are:

* Claude Fable 5.2, 5.1 and 5
* Claude Mythos 5.2 and 5.1
* Claude Opus 5.6, 5.5, 5, 4.8, 4.7 and 4.6
* Claude Sonnet 5.6, 5.5, 5 and 4.6
* Claude Haiku 5.5

Beta status applies to Claude Opus 4.5 and Claude Haiku 4.5, which interleave only with the deprecated extended thinking and the beta.